**Q: What's the right way to stop Claude Sonnet 5.6 from using a tool after a certain step? My plan was to leave it out of `tools` on later Messages API requests.**

Change that plan. On Claude Sonnet 5.6, dropping a tool from the request mid-conversation counts as an edit to earlier turns, and such edits return errors by default. Even when the request returns no error, Claude Sonnet 5.6 might keep calling the tool that you dropped, so a successful response doesn't prove that the tool is gone.

Remove the tool with a `tool_removal` block instead. That block is in beta.